`TUNNEL_ID` and `TUNNEL_DOMAIN` in `.env` must change when you reuse a Docker Compose directory for a tunnel that replaces a compromised MCP tunnel in Claude Enterprise. Enter the new tunnel's ID and domain after the Owner creates it and before you install. In place of the usual commands that prepare the deployment directory, run this in your directory:

```bash
sudo install -d -m 0700 -o 65532 -g 65532 data
```